# Troubleshooting: a Claude Academy course shows no quiz or completion badge

**Symptom.** You picked a course on Claude Academy expecting a quiz or a completion badge, and its listing shows neither.

**Cause.** Not every course is listed with them. Check whether yours is one of the exceptions below.

In "Learn the products", three courses are listed with no quiz and no badge:

- "Introduction to subagents", 4 lessons, 45 min
- "Introduction to agent skills", 6 lessons, 1 hr
- "The AI-native SDLC playbook", 14 lessons, 1.5 hr

In "Become AI fluent", the exception is "AI Fluency for Scientists (beta)". It has 40 lessons and takes 3 hr, yet lists no quiz and no completion badge. The beta label is not a reliable sign either way. The group's other beta course, "Building effective human-agent teams (beta)", has 5 lessons in 45 min and does list 1 quiz and a completion badge.

In "AI Fluency, for your world", the course without a quiz is pK–12 Train the Trainer, which has 4 lessons. It is easy to confuse with the course for pK–12 educators, which has 10 lessons and 1 quiz. The remaining audience courses list 1 quiz each: builders (9 lessons), creative work (8), educators (4), facilitators (7), nonprofits (9), small businesses (8) and students (5).

**Fix.** Read the course listing before starting. If a badge matters and time is short, "Building effective human-agent teams (beta)" offers one in the same 45 min that "Introduction to subagents" takes without one.